**Migration guide: taking existing user profiles to a second platform**

Suppose your end customers already have user profiles, the `uprof_` records that attribute Claude API requests to them, and you now want to serve some of those customers through another platform. Work out first whether the new platform will accept the IDs.

Besides the Claude API, three services check the ID on every request: Claude Platform on AWS, Claude Models on Google Cloud (Anthropic managed), and Microsoft Foundry deployments hosted on Anthropic. Each returns a `400` error of type `invalid_request_error` when the check fails. A malformed ID is one cause. Organization boundaries are the cause to plan for in a migration.

**Adding Claude Platform on AWS.** Outside Microsoft Foundry, the check can fail when the request and the user profile come from different organizations, even if both belong to you. Before routing traffic, ask your Anthropic account team to have the organization that holds the profiles share them with the other one.

**Adding a Microsoft Foundry deployment hosted on Anthropic.** Here the question is linking. The check can fail if the organization that holds your Foundry resource isn't linked to the organization that created the user profile.

**Adding Amazon Bedrock.** The ID goes in the request body instead of the header. This affects tooling as well. Claude Code and the Claude Agent SDK normally send `anthropic-user-profile-id` as a custom header, with one process per end customer because the header covers the whole process. On Amazon Bedrock, contact your account team instead of using that method.

Before cutover on a platform that checks every request, send one request with a real ID from the new organization and confirm that it succeeds.